A Claude in Chrome side panel session, when the panel runs as a Claude Cowork session, is saved in history like any other Cowork session. It lives with the Claude account rather than the machine it began on, so it can be picked up on the web, in Claude Desktop, or on Claude Mobile. This applies on Max, Ultra, and Team plans, on Pro plans as the rollout reaches the user, and on Enterprise plans where an admin has enabled it.